# Troubleshooting: an Agent Skill works on one Claude model but not another

**Symptom.** You wrote an Agent Skill, a set of instructions in a `SKILL.md` file, and tried it with one Claude model. Results were good. After you ran it with a different model, the results were worse.

**Cause.** Skills act as additions to models, so how well a Skill performs depends on the model underneath it. Instructions that work perfectly for Claude Opus might need more detail for Claude Haiku.

**Fix.** Test the Skill with every model you plan to use it with, and ask the question suited to each model family:

- For Claude Haiku (fast, economical), ask whether the Skill provides enough guidance.
- For Claude Sonnet (balanced), ask whether the Skill is clear and efficient.
- For Claude Opus (powerful reasoning), ask whether the Skill avoids over-explaining.

When one Skill serves several models, aim for instructions that work well with all of them.

**A caution when adding detail.** The default assumption in Skill authoring is still that Claude is already very smart, and only context Claude doesn't already have belongs in the file. Before keeping a new paragraph, ask whether Claude really needs the explanation, whether Claude can be assumed to have the information, and whether the paragraph is worth its tokens. After an edit made for one model, run the Skill again on the others.

**Prevention.** Good Skills are tested with real usage as well as being concise and well structured. Running real tasks on each intended model is how you learn whether Claude can find the Skill and use it effectively.